Ten days after switching on Claude's browser extension for a regional insurer's Enterprise organization, Oluwaseun hears nothing from the claims staff who had asked for it. When he stops by, they say they are still waiting to be told that it is ready.

No message was ever sent to them. When an owner enables Claude in Chrome for an Enterprise organization, users are not automatically notified. Claude in Chrome is the extension that allows Claude to read, click and navigate websites on users' behalf, and turning on **Enable for your team** under Organization settings > Claude in Chrome makes it available without announcing it. Oluwaseun can close the gap by communicating its availability through the company's internal channels. The announcement is a good place to mention that each user's browser still needs the extension deployed or installed.